Long lists in admin consoles hide things, as a developer at a moving company found while trimming the preset permissions on the login server entry for his dispatch agents. He had deleted everything that he could see except one row and thought the job was over.

The entry is the Keycloak client for a self-hosted Claude Managed Agents deployment, set up so that Keycloak accepts the workload authorization grants that the deployment signs. On its **Client scopes** tab, only `basic` stays of the scopes that the client starts with. The list has a second page with two more to remove, `roles` and `web-origins`. In the client's dedicated scope, **Full scope allowed** must be turned off.

The removal of `roles` is tested before use. In the operator's scope test, the added scope is `roles`, and it must get `invalid_scope`.